Five skills cover five jobs in fund research with Claude. Naming a datapoint goes to datapoint-finder, setting two funds side by side goes to fund-comparison, and filtering by criteria such as fees goes to fund-screener. A summary of a single fund or ETF comes from fund-summarizer, while Medalist Rating analysis comes from medalist-rating-analyzer. Together these five make up what is included in the Morningstar plugin on the claude.com marketplace.